`items.sources.model` and `items.sources.reply_mode` are read-only blocks in the `anthropic_beta_claude_tag_slack_workspaces` data source of the Anthropic Terraform provider, which is in public beta. Each one reports the settings level from which a workspace's value in `settings` comes: the first covers `model` and the second covers `reply_mode`. Both blocks share the same six nested attributes, one per level: `default`, `slack_channel`, `slack_default`, `slack_grid_channel`, `slack_parent_channel` and `slack_workspace`.